Home brewers paste recipe links into a brewing-log app, and its developer wants an agent to read those pages, skip an ad host, and avoid swallowing huge comment threads. He knows the three wishes but not where they go in the agent's definition. In Claude Managed Agents they all sit on one entry in the `configs` array of the prebuilt toolset, `agent_toolset_20260401`. The entry gives the tool in both `type` and `name`, sets `enabled`, and carries its settings alongside:

```json
{
  "type": "agent_toolset_20260401",
  "default_config": { "permission_policy": { "type": "auto" } },
  "configs": [
    {
      "type": "web_fetch",
      "name": "web_fetch",
      "enabled": true,
      "blocked_domains": ["ads.example.com"],
      "max_content_tokens": 50000
    },
    { "name": "web_search", "enabled": false }
  ]
}
```

`blocked_domains` names hosts that `web_fetch` cannot reach, and it cannot share an entry with `allowed_domains`. `max_content_tokens` caps fetched text but not binary content such as PDFs. Search stays off because this job only reads URLs.